**Q: How far does `CLAUDE.md` / `AGENTS.md` loading reach in Claude Managed Agents, and which flag disables it?**

No dedicated flag exists. The only way to stop this loading is to disable the `read` tool.

In a Claude Managed Agents (beta) cloud environment, reading a file can load `CLAUDE.md` and `AGENTS.md` as instructions from that file's directory and from its parent directories, up to the sandbox's working directory. Those files can reference others with `@` and a path, such as `@docs/setup.md`, and referenced files load too, up to five references deep.

References aren't confined to the project tree. One can point anywhere in the sandbox, for example `@/etc/hosts`. Treat repositories, packages and archives that outsiders can write as untrusted input.